**Worked example: returning a Claude Tag Slack workspace setting to its inherited value**

An administrator wants one Slack workspace to stop storing its own value for a setting and to inherit it instead. The Claude API's beta organization endpoints for Claude Tag, under `/v1/organizations/claude_tag/slack_workspaces`, offer three operations: List Slack Workspaces (GET on the collection), Get Slack Workspace (GET on `/{id}`) and Update Slack Workspace (POST on `/{id}`). This job uses the last two.

**First, find where the value comes from.**

```
GET /v1/organizations/claude_tag/slack_workspaces/{id}
```

The administrator reads `sources` in the response, which names the settings level behind each value. The field does this whether or not `include_inherited=true` is passed.

**Second, clear the setting.**

```
POST /v1/organizations/claude_tag/slack_workspaces/{id}
```

The request sends that one setting as null. Update Slack Workspace treats null as an instruction to clear the stored value, so the workspace inherits the setting. Because the update is partial, every setting left out of the request is unchanged. Had the administrator sent several settings and had one value refused, no setting in the request would have been stored, including the one sent as null.

**Third, check what now applies.** The administrator repeats the GET with `include_inherited=true`. In this mode `settings` holds what applies in the workspace after the organization's Slack defaults are taken into account, and `sources` shows the level that now supplies the value. If a settings level could not be read, this call fails with 503 rather than resolve against that level.